The email that a beekeeping-records app's developer was waiting for has arrived, and it isn't good news. Her two testers can still log in with their Claude accounts, while the public can't.

Review of an OAuth app for Sign in with Claude, which is in beta, has two outcomes. **Active** means that any Claude user can sign in. **Not approved** means that only test users can, which are the people on the **Test users** list on the app's **Settings** tab in the Claude Console. The beekeeping app is in the second state, so its testers can keep using it.

To ask for another review after **Not approved**, she contacts [Anthropic support](https://support.claude.com/en/articles/9015913-how-to-get-support). Until the status becomes **Active**, other beekeepers can't use the Claude sign-in.